Samira, who handles marketing for a bakery chain, types a request for a QuickDesign product image without saying where she is working. Nothing in her message shows whether she has the command-line tool or is in a browser.

For this case the QuickDesign skill tells Claude to ask: "Are you running this in Claude Code (with the CLI installed) or in claude.ai (web)?" The answer determines which surface Claude calls into. QuickDesign has a CLI path, the `quickdesign` binary on the user's machine, and an MCP path, a remote server added to claude.ai as a connector.

Samira's reply changes what happens next. In Claude Code with the CLI installed, the skill calls the CLI path faster and richer. On claude.ai, it has Claude explain that generation is currently CLI-only and offer installing the CLI, opening Claude Code or waiting for Phase 2.